A parcel-locker network is bringing up one more host so that Claude can query locker status. Setup fails, and the log says `maximum of 2 non-archived certificates`.

A Claude Enterprise MCP tunnel holds two certificate authorities (CAs) at most, so the new CA has no room. The fix takes three steps:

1. **Make room.** With an Owner, revoke an unused certificate.
2. **Continue.** If the failed install was removed, add the host (or the cluster) again. Otherwise, run setup again.
3. **Confirm.** Test the tunnel with a tool call.

Be sure that the CA is unused, because requests fail immediately on any install still using a revoked CA until an Owner adds it again or you replace it. On Helm, the setup log is available with:

```bash
kubectl -n mcp-tunnel logs job/mcp-tunnel-setup
```